Anthropic's Claude for government page carries a testimonial about Rwanda, with no speaker named. It opens: "This partnership with Anthropic is an important milestone in Rwanda's AI journey." The speaker's stated goal is to continue designing and deploying AI solutions that can be applied at a national level to strengthen education, advance health outcomes, and enhance governance, with an emphasis on Rwanda's own context.